`slack_grid_channel` is a settings level under `sources.guest_policy` and `sources.instructions` in the Anthropic Terraform provider's `anthropic_beta_claude_tag_slack_workspace` data source, where `sources` reports the level each setting comes from. It holds a read-only `slack` block with Slack's own identifiers for the channel under another workspace. `channel_id` starts with `C` or `G`, such as `C0456EFGH`. `workspace_id` identifies the workspace the channel is in and starts with `T`, such as `T0123ABCD`.

```
sources.guest_policy.slack_grid_channel.slack.channel_id
sources.guest_policy.slack_grid_channel.slack.workspace_id
sources.instructions.slack_grid_channel.slack.channel_id
sources.instructions.slack_grid_channel.slack.workspace_id
```